A help desk technician, Kofi, gets a ticket saying that one Slack action in Claude is unavailable to an analyst. He has been flipping settings at random and wants an orderly way to find the cause.

On the Claude Enterprise plan, connector access for a member whose role is set to "Custom" is evaluated in four layers, in this order:

1. The role grant: each connector or tool on a role is "Always allow," "Always ask," or "Blocked."
2. The combination across the member's roles: the most permissive grant for each tool applies.
3. The organization-wide tool policy under Organization settings > Connectors: the stricter of policy and grant applies.
4. The member's own setting, chosen within the ceiling that the earlier layers produce.

Kofi checks them in sequence. Claude Code adds Managed Settings policies as a further layer, and Claude Cowork adds a gate for write-capable tools.